**How to run the morning-plant-pulse compute engine**

The morning-plant-pulse skill in Anthropic's Claude for Manufacturing plugin does its arithmetic in one place: `scripts/pulse_compute.py`, a standard-library Python script run once per pulse. The script reads the plant's export folder (CSV files, or XLSX with one table per sheet), identifies each file by its header, and computes every figure printed on the skill's Operations page. The code that builds the page selects and formats those figures and calculates nothing.

```
python3 -I ../scripts/pulse_compute.py --exports exports --out pulse-output \
  [--day 2026-08-31] [--profile <profile_path>] [--rates <rates_path>] [--diagnoses exports/diagnoses] \
  [--manifest columns.json] [--run-time 2026-09-01T04:10:00-04:00] [--tz America/New_York]
```

The flags in brackets are optional.

1. **Choose the day.** Pass `--day` for a specific production day. Without it, the engine uses the `Production day` named in the plant context, or failing that the latest day covered by all three of the plan, output and downtime exports. It says which it took.
2. **Supply the plant context.** `--profile` accepts any file containing the `## Plant context` block: the `profile_path` returned by `plant_setup.py find`, or, for an older profile, the memory file or a `plant-context.md` in the drop. With no profile, the time zone and day start are assumed and recorded in `context.assumptions`.
3. **Supply the rates.** `--rates` takes the `## Plant rates` file at `rates_path`. Its downtime cost per hour overrides a value left in an older profile.
4. **Locate the diagnoses.** Breakdown-diagnosis records, in YAML or JSON, come from `exports/diagnoses/` unless `--diagnoses` names a different folder.
5. **Map unfamiliar headers only when needed.** `--manifest` exists solely for a plant whose headers the engine does not recognise, and takes JSON of this shape:

```json
{"roles": {"<file>": "output"}, "columns": {"output": {"qty_good": "<header>"}}}
```

Any file the engine cannot place appears in `context.files_not_used`, with the reason.